A portfolio manager opens a spreadsheet a colleague forwarded and cannot tell which companies it covers, what period it reflects or whether the numbers are millions or billions. The comps-analysis skill, part of the Market Researcher agent plugin in Anthropic's anthropics/financial-services repository, addresses this by telling Claude to begin a comparable company analysis (a peer comparison spreadsheet) with a three-row header block:

```
Row 1: [ANALYSIS TITLE] - COMPARABLE COMPANY ANALYSIS
Row 2: [List of Companies with Tickers] • [Company 1 (TICK1)] • [Company 2 (TICK2)] • [Company 3 (TICK3)]
Row 3: As of [Period] | All figures in [USD Millions/Billions] except per-share amounts and ratios
```

The first row carries the title, the second names each company and ticker with "•" between them, and the third states the period and units. The skill's reason is immediate context: whoever opens the file knows what it is, when it was created and how to interpret the numbers.